`storage_already_registered` and `storage_changed_concurrently` are returned with HTTP status 409 by the Claude API's beta External Storage endpoints. The first covers a bucket for which the organization already has External Storage it has not deleted, and the second covers a storage setting that another request changed during this one. `storage_verification_failed` and `unsupported_region` use HTTP status 400 instead. They cover storage that failed verification and a `provider_config.region` where External Storage is not available.